**How do I stop repeating our coding conventions to Claude Code every session? We already have an AGENTS.md for another tool, if that matters.**

Put the conventions in `CLAUDE.md`, a markdown file that you add to the root of your project. Claude Code reads it at the start of every session, which makes it the place for coding standards, architecture decisions, preferred libraries, and review checklists.

Your existing file does matter. When a repository already contains an `AGENTS.md` written for other coding agents, Claude Code can read that file in place of a `CLAUDE.md`.